Which Claude for Legal plugin fits depends on the work. Data processing agreements (DPAs), data subject access requests (DSARs), privacy impact assessments (PIAs), privacy triage and policy monitoring fall under `privacy-legal`. Reviews of hires and terminations, worker classification, leave and investigations fall under `employment-legal`. M&A diligence, closing checklists, board consents and entity compliance go to `corporate-legal`. In-house review of vendor, NDA and SaaS agreements, plus renewals and escalations, goes to `commercial-legal`. Each is a directory in Anthropic's anthropics/claude-for-legal repository.